**Getting a plugin's MCP tools to claude.ai users**

To give people on claude.ai the tools of a Claude Code plugin's MCP server, point the plugin at a remote server with an `https://` URL. Both claude.ai and Cowork present a remote server to the user as a connector. The remote form is needed because claude.ai doesn't run the other kind, a local stdio server, which the plugin launches through `command` (for example `node` with `${CLAUDE_PLUGIN_ROOT}/server.js` as its argument). Local stdio servers work in Claude Code and in Cowork sessions that run on the user's machine in the Claude Desktop app.